Answering ATO (authority to operate) and IG (inspector general) requests without moving sensitive material is possible when a usage export holds nothing but metering data. The conversations are kept separately: their history remains local to the device that the agency manages. Anthropic describes both of these properties as part of oversight in Claude for Government.